# Troubleshooting: organization webhooks go quiet and the Admin API returns 500

**Applies to:** organization webhooks (beta) on the Claude API, for organizations whose default workspace uses a customer-managed encryption key held in their own key management service (KMS).

**Symptoms:** Events stop arriving at one or more webhook endpoints. Requests under `/v1/organizations/webhooks` fail, usually with a `500`.

**Likely cause:** Anthropic can't use your key. Endpoints are stored in the default workspace, where the key encrypts an endpoint's `name`, `description`, and signing secret. After any one of those values has been encrypted with it, the endpoint depends on the key.

**Confirm the pattern:**

- Getting or deleting an endpoint fails only if that endpoint depends on the key.
- Deliveries fail for those same endpoints, whatever the event type.
- Listing fails for everything as soon as a single endpoint depends on the key.
- Creating, updating, and replacing a secret usually fail for all endpoints.

A failed list request alongside a successful get on an older, untouched endpoint fits this pattern.

**Fix:** Make the key usable by Anthropic again. You don't need to send `"state": "enabled"` for this failure, because the endpoints stay enabled and deliveries restart once the key works.

**Afterward:** Events that couldn't be delivered during the outage were dropped and will not be resent. Catch up by checking that each endpoint's `state` is `enabled`, then checking the underlying resources, for example by listing and validating your encryption keys and listing your customer-owned storage buckets.

**When there is no fix:** If the key was deleted in your KMS, every failure above is permanent, and the organization can't create another webhook endpoint.